**I figured `claude -p` skips folder trust entirely. So a `headersHelper` in my project's `.mcp.json` should just work there, right?**

Not since Claude Code 2.1.238. That release, dated August 20, 2026, made an MCP `headersHelper` in a project `.mcp.json` depend on the folder's trust dialog having been accepted, and the requirement explicitly covers non-interactive runs with `claude -p`. The same condition was placed on inline MCP (Model Context Protocol) servers defined in agent files, whether those files belong to the project or come from a directory added with `--add-dir`. If the helper or an inline server isn't working, make sure the trust dialog has been accepted for the folder it comes from.